**Re-downloading every Merkle tile on each verification run feels wasteful. Is any of it safe to keep?**

The complete pieces are. In the Access Transparency transparency log (beta, read through the Compliance API), a full tile of hashes and a full entry bundle never change, so both arrive with this header:

```text
Cache-Control: private, max-age=604800, immutable
```

Your own client may reuse them for 604,800 seconds, which is seven days. All other responses arrive with `Cache-Control: private, no-store`. That group includes checkpoints, proofs, keys, errors and partial tiles. A tile therefore qualifies for caching only when it is full, so check the header on each response rather than caching by URL path.